Workspace lists in a KMS key policy for customer-managed encryption keys (CMEK) on Claude Platform on AWS determine which workspaces can use the key. They come in two kinds: compartment IDs in the `StringEquals` entry, and full workspace ARNs in an `aws:SourceArn` array. Whichever kind your policy uses, each list has to contain every workspace that already has the key attached.